# What remains in Claude's prompt after a summary is written

A conversation sent to the Claude Messages API is a list of messages, but the list a client sends and the content the model works from can differ. Threshold compaction creates that gap. It is a beta feature (header `compact-2026-01-12`, edit type `compact_20260112`) in which the API summarizes older context once input tokens reach a configured threshold. Supported models include `claude-opus-5-6` and `claude-sonnet-5-6`.

The summary comes back as a content block that opens the assistant response:

```json
{
  "content": [
    {
      "type": "compaction",
      "content": "Summary of the conversation: The user requested help building a web scraper..."
    },
    {
      "type": "text",
      "text": "Based on our conversation so far..."
    }
  ]
}
```

This block works as a boundary, provided that the client returns it. Sending it back on later requests is required for the shorter prompt to continue, and in Python one line does it: `messages.append({"role": "assistant", "content": response.content})`. On receiving the block, the API disregards all content blocks positioned ahead of it. Old messages can therefore stay in the list untouched while the API handles their removal. With async tools, leaving them there is the one approach that is always safe.

A long session may cross the threshold repeatedly and accumulate several such blocks. The last one defines the final state of the prompt, because its summary replaces the content before it.

The boundary applies to reasoning too. Thinking blocks from before a `compaction` block aren't carried forward, which leaves the summary as the model's only record of that earlier work. A developer who supplies custom `instructions` on the edit should list what the summary has to retain.

One exception applies: a block whose `content` is `null` is ignored, and nothing was compacted.